Application code that calls the Claude API can be free of both a stored key and any token-renewal routine. The work is divided between two parties: the identity provider signs a JWT for the workload, and the Anthropic SDK does the rest. It trades the JWT for an Anthropic access token, attaches the result to every request, and repeats the trade before that token runs out. Issue, exchange, then send and refresh: these are the three stages of Workload Identity Federation.